**I thought the employment-legal matter intake only had a yes/no confidential flag. Is that all there is?**

No, there are three levels. When you create a matter with `/employment-legal:matter-workspace new <slug>` in the employment-legal plugin of Anthropic's claude-for-legal repository, the intake interview asks for a confidentiality level of standard, heightened or clean-team. The matter-workspace skill attaches a specific effect to the middle one: heightened prompts extra care in cross-matter settings. The template for `matter.md`, the file that records a matter's core details, has a line for your choice near the top:

```markdown
**Confidentiality:** [standard / heightened / clean-team]
```